Message history is the first thing to inspect when parallel tool use, meaning several tool calls in one response, occurs less often than expected on the Claude API. Badly formatted tool results in that history are the most common cause. All `tool_result` blocks answering one assistant turn belong together in a single user message. A history with one user message per result "teaches" Claude, for instance `claude-opus-5-6`, to avoid parallel calls. With async tools, the grouping applies to each call's first result block only.